# Worked example: tracing a workbook change in a gateway deployment of Claude for Excel

A team runs Claude for Excel, part of Claude for M365, as a direct-provider deployment through an LLM gateway. The add-in sends traces to the team's own OpenTelemetry collector. Users sign in with neither a Claude account nor a Claude for Government sign-in. An administrator wants to know how a budget workbook was changed and whom to ask about it.

**Isolating the session.** Each turn has a root span called `agent.query`. In a direct-provider deployment, the administrator filters those spans by `session.id` to get one session and checks `document.url` to confirm that the file is the budget workbook.

**Listing the tool calls.** From here the method matches Claude Enterprise. For each turn, she follows the trace ID down to the `agent.tool_execution` spans and orders them by timestamp. `tool.input` holds the attempted action, `tool.output` holds the outcome, and `tool.accept_decision` records whether approval was required before the tool began.

**Finding the person.** With this kind of sign-in, no span names the user, so she turns to the gateway's logs. She picks one `agent.stream` span from the session whose model call completed and copies its `request_id`. She then searches the gateway logs for a message `id` with the same value. Because the response is streamed, that `id` appears near the beginning, in the `message_start` event. Had the add-in connected straight to a cloud provider, she would search that provider's logs instead.

The last step succeeds only when the logs both record the `id` and identify individual users. If everyone shared one gateway token, that token alone would not tell her who ran the session.